**Q: My Java app waits until Claude has finished the whole reply before showing anything. Can I get the output piece by piece?**

Yes, by streaming the response. The Anthropic Java SDK defines streaming methods that hand you the response as a sequence of "chunks", and your code can act on each one the moment it arrives. For the Messages API of Claude, the method is `client.messages().createStreaming(params)`, and every chunk is a `RawMessageStreamEvent`:

```java
AnthropicClient client = AnthropicOkHttpClient.fromEnv();

MessageCreateParams params = MessageCreateParams.builder()
    .maxTokens(1024L)
    .addUserMessage("Hello, Claude")
    .model(Model.CLAUDE_OPUS_5_6)
    .build();

try (StreamResponse<RawMessageStreamEvent> streamResponse = client.messages().createStreaming(params)) {
    streamResponse.stream().forEach(chunk -> IO.println(chunk));
}
```

`IO.println` is JDK 25 style. The SDK itself supports Java 8 and later, where you would write `System.out.println`.